**Q: I have time for one structural improvement to an Agent Skill (the `SKILL.md` instructions Claude loads when they're relevant). Small errors keep surviving into the final output. What would you add?**

Add a feedback loop. Instead of ending the instructions at "produce the result," write them so that Claude checks the work in a cycle: run a validator, fix the errors it reports, and repeat. The cycle ends only when the validator comes back clean. This pattern greatly improves output quality.

In its shortest form, the loop looks like this:

```markdown
1. Do the work
2. Run the validator
3. If it reports errors, fix them and run it again
4. Only proceed when validation passes
```

The validator can be a script or a reference document that Claude compares its draft against.